**The Event Model Behind Claude Code Mods**

Anthropic introduced mods for Claude Code on October 1, 2026. A mod is a small TypeScript function that changes how Claude Code works. Mods can rewrite a prompt, add new UI, replace a built-in feature, or add functionality that is entirely new.

*Events.* The mechanism rests on events. Each time Claude Code does something, it emits an event; calling a tool, asking for permission, and drawing part of the screen are all examples. A mod is a function that hooks into one of these events.

*Placement.* Four positions are open to a mod relative to its event:

1. Before the event.
2. After the event.
3. Instead of the event.
4. Wrapped around the event, with code running both before and after.

*Capabilities.* According to Anthropic, one function is enough for a mod to do any of the following. It can rewrite a prompt before that prompt reaches the model. It can block a tool call, rewrite it, or retry it. When Claude Code asks for permission, a mod can approve or deny the request. A mod can also redact secrets from tool output before Claude reads that output.

*Ordering.* More than one mod may hook the same event. In that case the mods run in the order in which they load. The first mod to load sees the event first and sees the result last. This rule is what lets a user stack mods written by different authors.